**I assumed that with Claude for Teachers each teacher signs up separately and a district has no way to group them. Is that still how it works?**

Not since August 28, 2026. Claude for Teachers for schools and districts lets U.S. K-12 school and district leaders bring their educators and staff into one centrally managed organization. Everyone in it is covered by a single set of K-12 Terms, and the organization gets enterprise features like single sign-on, role-based access controls, and domain claiming.